**Going by the name, I figure Augment Code wants to help engineers and not replace them. Is that the company's stated position?**

It is. Co-founder Scott Dietzen said in Anthropic's case study on Augment Code: “Our vision from the outset was to augment, not replace human software engineers. Humans have a deep understanding of how software should evolve to meet business needs.” He said Augment wants to accelerate development by removing the technical barriers that slow teams down. The company, which uses Claude on Google Cloud, was also working on more independent AI. CTO Igor Ostrovsky said, “We’re building agents that can accomplish larger tasks independently while gaining deeper understanding of organizational knowledge and data.”